**The LinkedIn carousel that Claude made from my whitepaper reads like it's meant for engineers. Do I need to mark up every line that should be simpler?**

No. Send a follow-up message in the same Claude.ai conversation that says who the audience is and what they want. Claude adapts its writing style across technical, professional or general audiences, and it doesn't need you to spell out each change. A short request is enough:

```
This carousel copy feels too technical for my audience. Rewrite it
for everyday users who want main takeaways, not intricate details.
```

Review the repurposed output first, then use follow-ups like this one to tailor both tone and complexity where needed.